**Which permission modes can I pick in a Claude Code cloud session? I can't find Manual.**

Manual isn't among the cloud choices. The permission modes available in Claude Code depend on where the session runs:

| Session type | Permission modes |
| :- | :- |
| Cloud session (cloud VM) | Accept edits, Plan, Auto |
| Local session in the terminal | All modes |
| Local session with Remote Control, from claude.ai and the mobile app | Manual, Accept edits, Plan, or Auto |

If you want Manual while chatting from claude.ai or the mobile app, use Remote Control, which keeps the session on your own machine. The "all modes" row describes the terminal specifically, not local sessions in an IDE or the Desktop app.